A budget of $2 per million input tokens and $10 per million output tokens, with room for 1M tokens of context and up to 128K tokens of output, fits three Claude models. What tells them apart on the bill is the prompt-cache read: $0.10 per million tokens is the rate on the two newer ones, and it does not describe the oldest. The models are Claude Sonnet 5.6, which is current; Claude Sonnet 5.5, its still-served predecessor, where the cache-read price changed; and the earlier Claude Sonnet 5.